On a Wednesday morning in UTC, the newest Claude Enterprise engagement data is usually Monday's, 2 days back. Tuesday's figures typically arrive by about 13:00–13:30 UTC on Wednesday, which makes the lag 1 day. This schedule applies to the endpoints that serve one snapshot per requested date for user activity, summaries, projects, skills, and connectors: the engagement and adoption endpoints of the Claude Enterprise Analytics API.